Checking whether a Claude message batch has finished looks like a job for `==`, since `MessageBatch.ProcessingStatus.ENDED` reads like an enum constant. In the Anthropic Java SDK the status is an instance of a class, so the test needs `equals` instead.

```java
if (batch.processingStatus().equals(MessageBatch.ProcessingStatus.ENDED)) {
    System.out.println(batch.id() + " has ended");
}
```

The Message Batches API accessor that this rule applies to is `processingStatus()` on `MessageBatch`.